New numbers can contradict the story on a slide, as when the text reads "margins compressed" and the updated margins have risen. They can also arrive in a different notation, with `$M` in the user's mapping and `$MM` in the presentation. Deck-refresh, a skill in Anthropic's pitch-agent plugin, resolves both cases conservatively. Claude points out the narrative mismatch and leaves the wording unrevised, and it follows the deck's notation over the mapping's. The skill sums up the second rule as "Values change; style stays."